**An emoji and then nothing visible**

Rashid, a sales engineer, tagged Claude in a Slack channel and saw an emoji appear on his message. Last week a similar request showed a progress marker in the thread, but this time there isn't one, and he wonders whether Claude dropped his question.

Claude Tag hasn't missed it. The marker he remembers is the working indicator, which appears at the bottom of the thread with a **Stop** button once a working session starts. A working session is what Claude starts in a thread when a request needs investigation, tools, or a longer exchange.

An emoji reaction with no indicator means that Claude picked the message up and is either still deciding what to do or answering directly in the thread. Rashid doesn't need to tag Claude again and can watch the thread under his message.